**Q: Hi! First week with the Zoom Video SDK for Windows. My understanding is that I can message the whole session or just one person, both from the same chat object. Have I got that right?**

You have. Both kinds of message go through the chat helper singleton, `IZoomVideoSDKChatHelper`, which `sdk->getChatHelper()` returns. The Zoom plugin's video-sdk skill in Anthropic's knowledge-work-plugins repository gives this example:

```cpp
IZoomVideoSDKChatHelper* chatHelper = sdk->getChatHelper();
chatHelper->sendChatToAll(L"Hello everyone!");
chatHelper->sendChatToUser(user, L"Private message");
```

`sendChatToAll` reaches everyone, while `sendChatToUser` sends a private message to the user you pass in. Chat events come back through your delegate, the event-callback class implementing `IZoomVideoSDKDelegate`, in the method `onChatNewMessageNotify`.